"Claude Code: Foundations" is an Anthropic webinar for people who are new to Claude Code, Anthropic's agentic coding tool. It is offered on multiple dates and runs for one hour. Anthropic's Claude Code specialist team leads it as a hands-on introduction, with live demos throughout that are run against a real service.